**Q: I've shipped a few single-agent systems and I'm weighing a move to specialists behind an orchestrator. What are the downsides?**

Anthropic's January 23, 2026 article "Building multi-agent systems: When and how to use them" warns of two. The first is routing complexity: the orchestrator, the agent that delegates to the specialists, has to classify each request correctly and send it to the right agent, and misrouting leads to poor results. The second is prompt maintenance overhead, which increases when you keep multiple specialized agents.

The article also states the condition under which the approach pays off most: specialization works best when domains are clearly separable and routing decisions are unambiguous.